**We only use `bash` and `memory`, no custom tools. Surely the Claude API handles the back-and-forth for us?**

It doesn't. `bash` and `memory` are Anthropic-schema tools, and those are client-executed just like user-defined tools. Both kinds require your application to drive the agentic loop, the repeated exchange of tool calls and results, because the model can't run your code.

Every tool call is a round trip. The model asks for an operation, your application executes it, you report the output back, and the model continues. A task in which Claude runs a shell command, considers the output and then runs another needs your code to complete that trip each time. Without the loop, the conversation stops at the first tool request.